A craft brewery's batch planner streams from Claude Opus 5.6 and has a small filter at the top of its event loop: skip anything with no text. The developer then adds the `thinking-token-count-2026-05-13` beta header to drive a "reasoning so far" readout, and the readout barely moves.

The filter is throwing estimates away. Under this beta header, the Claude API adds `estimated_tokens` to `thinking_delta` events, and such an event can have an empty `thinking` string:

```sse
event: content_block_delta
data: {"type":"content_block_delta","index":0,"delta":{"type":"thinking_delta","thinking":"","estimated_tokens":150}}
```

Here there is nothing to print, yet the delta reports roughly 150 reasoning tokens since the last estimate. The loop should read `estimated_tokens` before it checks for text, treat `null` as no estimate, and add each number to the readout. Claude Opus 5.6 and Claude Sonnet 5.6 send estimates with any `display` value, and other models with any value except `"summarized"`.